**Thread-only repositories in Claude Code Projects**

A thread-only repository is one that a cloud thread adds to itself because its task needs code that the Claude Code project doesn't have. A note in the thread says the repository was added to this thread only. The clone happens partway through the task, so the repository's `CLAUDE.md` wasn't there when the thread started. The addition doesn't carry forward either: the next thread starts without that repository. Projects, where Claude runs tasks as parallel threads, are in public beta on Pro, Max, Ultra, Team, and Enterprise plans.